**Deny rules in the Claude Agent SDK**

Deny rules come from the `disallowed_tools` option or from a settings file the Claude Agent SDK loads. If one matches a tool call, Claude Code denies the call and never invokes the `canUseTool` callback. The denial stands in `bypassPermissions` mode and also when a hook returned `allow`. In Python, this rule denies `Bash` calls matching `rm *` as written:

```python
disallowed_tools=["Bash(rm *)"]
```